**Q: A removal request that included a service account failed, yet the failure event shows no `svac_` IDs. Bug?**

This is expected. In the Claude Compliance API feed at `GET /v1/compliance/activities`, a failed request to remove members from a group is logged as `group_member_removal_failed`, and its `member_ids` are always recorded as user IDs. The reason is that whether a member was a service account is only established once its removal succeeds, so the failure event can't use the `svac_...` service account form that `group_member_removed` uses. Keep a second point in mind: the array lists the members the request attempted to remove, and some of them may have been removed before the failure. Don't read the event as proof that the group in `group_id` is unchanged.